# Email thread: growing a Python demo into a Claude agent with live status

**From Priya:** My demo streams text from Claude Opus 5.6 with the Anthropic Python SDK:

```python
client = anthropic.Anthropic()

with client.messages.stream(
    model="claude-opus-5-6",
    messages=[{"role": "user", "content": "Hello"}],
    max_tokens=256,
) as stream:
    for text in stream.text_stream:
        print(text, end="", flush=True)
```

Next I want tools, a status line, and a preview of tool arguments while they load. Where do I begin?

**From Tomas:** For the status line, look at the thinking display setting, which decides the text carried by `thinking_delta` events. Two beta values suit you. `"titles"` gives brief headings describing Claude's current work, with at most one title in any delta. `"updates"` is narrower: it passes along only the progress notes written between tool calls, and only some models write those.

The argument preview is easier than it sounds. Tool arguments stream as `input_json_delta` fragments of partial JSON, and the Python SDK's streaming helpers, like the TypeScript ones, give you the parsed `input` incrementally. You could also run partial JSON parsing with a library such as Pydantic.

**From Priya:** So I fire the tool as soon as the preview looks complete?

**From Tomas:** No. Wait for the stop reason, and run tool calls only if it is `tool_use`. A `tool_use` block may be left open with no `content_block_stop` at all, and when that happens nothing else follows it as a block. Also plan for a preview with nothing to animate: the input of a strict tool call might land in one piece when the call ends.